A solo founder with a dog-walking marketplace has one VM, an MCP server for walker schedules, and no appetite for running a cluster. She wants a tunnel deployment that starts small and can gain redundancy later.

The Docker Compose install of MCP tunnels on Claude Platform fits that plan. It deploys the tunnel stack as hardened containers on a single host that has Docker and Docker Compose installed. When availability matters more, she can replicate the same configuration across additional hosts.

Access comes first, because the feature is a research preview: she requests it at https://claude.com/form/mcp-tunnels. Beyond that she needs a tunnel, a way for the host to authenticate to the Tunnels API (programmatic access is recommended, manual provisioning is the alternative), outbound connectivity, and her MCP server reachable from the VM. MCP tunnels in Claude Enterprise are covered by separate instructions.